**Q: What does a complete `client.beta.sessions.update` call look like when a session should have both the agent toolset and Linear's MCP tools?**

With the Python SDK for Claude Managed Agents (beta), pass both arrays inside `agent`:

```python
client.beta.sessions.update(
    session.id,
    agent={
        "tools": [
            {"type": "agent_toolset_20260401"},
            {"type": "mcp_toolset", "mcp_server_name": "linear"},
        ],
        "mcp_servers": [
            {"type": "url", "name": "linear", "url": "https://mcp.linear.app/sse"}
        ],
    },
)
```

The `mcp_servers` entry declares the server under the name `linear`, and the `mcp_toolset` entry uses that same name in `mcp_server_name`. Each array replaces the session's current one, so add any existing entries that you want to keep. The session must be `idle` with no open workflow run, and the underlying agent isn't modified.